Claude Duet's research preview began with startups, founders, and small businesses, and Anthropic later expanded it to more users and countries. According to Anthropic, what it learned in the preview shaped the version of the proactive work agent released on December 10, 2026 in four ways. That version finishes more of the work, interrupts the user less often, integrates more deeply with other Claude products, and shows more of what it is doing.